**The Claude for Excel to Claude for Word handoff**

Claude for Word picks up the conversation that a user had in Claude for Excel. In Claude Academy's reserve review workflow, this means that when the filing memo is opened in Claude for Word, it already knows which formulas were fixed and which reserve movements need narrative. The user skips re-explaining the reserve walk (the quarter-to-quarter change in the reserve figures) and can simply say "draft the reserve adequacy section and the methodology disclosure."